Did the fallback credit apply to a retry? With Claude Platform's beta client-side fallback middleware, which resends a refused request to models the developer lists, the answer is in the response's usage data. Make the request without streaming, since the check uses a non-streaming response, and then read `usage.fallback_credit`.